**What Claude Enterprise project tags cover**

Project tags, the Claude Enterprise beta that groups project spend by codes like a charge code, cover chat and Cowork in a project. They also cover Claude Code in the terminal or on desktop, on one condition: the project ID has to be added to `settings.json` as `attributionProject`. Anthropic stated this coverage in its changelog entry of November 6, 2026.